# The life of an environment in the beta Environments API

The Claude platform's beta Environments API manages environments through six endpoints, all rooted at `/v1/environments`. Two of them address the collection as a whole, and four address a single environment through its ID, written `{environment_id}` in the path.

At the collection level, the HTTP method decides the action. Sending `POST /v1/environments` creates a new environment with the configuration that the request specifies. Sending `GET` to the same path lists environments, and that listing supports pagination.

Once an environment exists, its own path serves three purposes. `GET /v1/environments/{environment_id}` retrieves that specific environment. `POST` to the same path updates the configuration of the existing environment. `DELETE` to the same path deletes the environment, and the response is a confirmation of the deletion.

The sixth endpoint adds a suffix to the path: `POST /v1/environments/{environment_id}/archive` archives the environment with that ID. After archiving, the environment cannot be used to create new sessions.

```
POST   /v1/environments                           create
GET    /v1/environments                           list (paginated)
GET    /v1/environments/{environment_id}          retrieve
POST   /v1/environments/{environment_id}          update
DELETE /v1/environments/{environment_id}          delete
POST   /v1/environments/{environment_id}/archive  archive
```

Three of the six operations use `POST`, so the path is what tells them apart. With no ID, the request creates. With an ID, it updates. With an ID followed by `/archive`, it archives.